User-defined labels on an Anthropic Workspace take the form of string key-value pairs, and a key is not allowed to begin with `anthropic`. In Terraform, the Anthropic provider's `anthropic_workspaces` data source reports these pairs for each Workspace it lists. They are found in the read-only `tags` attribute, typed as a Map of String, on every entry of `items`.